`claude_code_key_creator_not_member` and `organization_on_hold` are error codes that the Claude API's Delete Skill endpoint (`DELETE /v1/skills/{skill_id}`) can return. Both come with HTTP status 400. The code appears in the response body as the value of `error.details.error_code`. These two are not the only possible failures, since any method in the Claude API can also return the general HTTP errors.